Omar runs the software for a small translation agency. A colleague says that labeling the pieces of their prompt will improve Claude's replies, and Omar wants to see for himself before changing the code.

He can run a before-and-after check of XML tags, the angle-bracket labels that mark parts of a prompt on Claude Platform. It needs a prompt with at least two parts, such as instructions and a document.

1. Send the prompt without tags and save Claude's reply.
2. Wrap each part in a tag that says what the part is, and change nothing else in the prompt.
3. Send it again with the same text filled in, then compare the two replies.

Omar looks for mixed-up parts, such as Claude summarizing the wrong document. Because Claude's replies vary, this single comparison is only a start.